A developer at a podcast-transcription startup is creating a Google Cloud Storage bucket for Anthropic to write to. She has to fill in a location and is about to copy whichever one her other buckets use.

For customer-owned storage, the Enterprise Frontier Safeguards feature (in beta) that keeps a workspace's Sealed Safety Data in your own bucket, the allowed choices are in the Claude Console. Open the **Connect storage** dialog and look at the **Google Cloud region** list. Any region there works. Registering through the Admin API takes a single region, not a dual-region or multi-region.

Anthropic recommends `us-east5`, because Anthropic reads and writes your bucket from `us-east5`. Choosing another listed region can affect your network transfer costs, so check her usual region against the list and weigh that cost before picking it over `us-east5`.